**`self-hosted-runner decode-token`**

`decode-token` is a subcommand of `self-hosted-runner` in Claude Code that reads the claims in a session's JWT. It looks for the token in three places, in this order: an argument, the `CLAUDE_CODE_SESSION_ACCESS_TOKEN` environment variable, and stdin. A wrapper script in a self-hosted environment (public beta on Team and Enterprise plans) calls it through the runner's own binary:

```bash
"$CLAUDE_RUNNER_CLAUDE_BIN" self-hosted-runner decode-token
```

When the runner sits behind a self-hosted Agent Proxy, the subcommand requires a runner that registers directly.